A `compaction` block has to travel back to the Claude API on subsequent requests. The API returns it when beta compaction (Fable / Mythos 5/5.1/5.2, Opus 4.6+, Sonnet 4.6+) summarizes earlier context on the server. In Python, keep it by storing the entire content list as the assistant turn:

```python
messages.append({"role": "assistant", "content": response.content})
```

An expression like `next(block.text for block in response.content if block.type == "text")` is fine for display, but saving only its result drops the block.